Claude Duet can't be opened after a paid Claude plan ends, and its scheduled tasks are put on hold. The user's Claude Duet data is kept, so it is there on resubscribing. Users who don't want Anthropic to keep that data should delete their Claude Duet data before the plan ends.